**MCP servers on the Claude Platform**

MCP servers connect Claude to third-party tools, and the developer doesn't have to write a tool schema to make the connection. On the Claude Platform they are one way to extend an agent beyond the developer's own code. The Claude Platform 101 course covers MCP servers together with Skills, which package a procedure for reuse, and with Anthropic's built-in tools.